A single spreadsheet row, "all Claude data: our key," is how a developer at a brewery-supply wholesaler sums up next month's change. The company has an order-status bot on Claude Platform, and its sales staff work in Claude Enterprise.

One row won't describe customer-managed encryption keys (CMEK) accurately. With CMEK, Anthropic uses a key the customer holds to encrypt certain data at rest, and coverage follows the product. The product decides three things: what the customer's key encrypts, what stays under Anthropic's key, and which features turn off or change.

The developer should check each product separately before attaching anything. Anthropic describes what CMEK covers on Claude Platform, where a feature or kind of data can be looked up, and what it covers on Claude Enterprise, including what users will notice. Checking first matters because an attached key can't be removed or replaced.